A Managed Agents agent definition on Claude Platform might list a custom skill with `skill_id` set to `"skill_abc123"`, and a maintainer may want to look up that one skill. The value is an ID from the Skills API, so it fills the `{id}` slot of the single-skill path. The maintainer sends `GET /v1/skills/{id}` with the ID substituted, which is the operation named Get Skill.